**Q: I set up my Telegram bot for Claude Code a while back and honestly can't remember what state I left it in. How do I get an overview?**

Run `/telegram:configure` with no arguments. This skill, from the Telegram plugin in Anthropic's claude-plugins-official repository, tells Claude to read both state files and report:

- **Token:** set or not set. If set, only the first 10 characters appear, masked like `123456789:...`.
- **DM policy:** the current policy, with its meaning in one line.
- **Allowed senders:** a count, plus display names or IDs.
- **Pending pairings:** a count, with codes and display names if any.

The report ends with a concrete next step for that state. With no token saved, for example, Claude points you to `/telegram:configure <token>` using the token from BotFather.